**Who decides what runs next in Claude Code?**

Work done away from the main Claude Code conversation can be directed in two ways. In one, Claude chooses the next step turn by turn, and every worker reports a summary to the conversation that launched it; those workers are subagents. In the other, the decisions belong to a script written by Claude, many subagents run in the background under it, and a single result comes back. That second arrangement is called a dynamic workflow.